`tool_result` blocks are what unblock a pending advisor call when the executor model has called both the Claude API's advisor tool (beta) and a client tool in one turn. A client tool is one that your application runs. In this mixed case the response stops with `stop_reason: "tool_use"`, and the advisor call has not yet run. Return the `tool_result` blocks as you normally would, keeping the advisor in `tools`. The pending advisor call then runs at the start of that next request.